An architect at a logistics firm is writing a memo on adopting the Model Context Protocol (MCP). A skeptical director asks whether tracking the retirement of single features apart from version labels is an MCP oddity, or something established projects also do.

The architect can answer from SEP-2596, MCP's Specification Feature Lifecycle and Deprecation Policy, a Final proposal created 2026-04-17. It cites three precedents that keep feature-level deprecation rules alongside their release versioning:

- the Kubernetes deprecation policy
- the Node.js deprecation cycle
- IETF practice such as RFC 8996, which deprecates TLS 1.0 and 1.1 within the TLS protocol family

The memo can give their shared reason too. A state for a whole release does not show whether one part of it is being retired. MCP therefore marks features Active, Deprecated or Removed, independently of a revision being Draft, Current or Final.